**The Claude for Legal plugin I installed doesn't handle the task I need. What now?**

The QUICKSTART.md in Anthropic's anthropics/claude-for-legal repository suggests two routes. One is to look for a better match by running this command from the `legal-builder-hub` plugin, which is aimed at legal ops staff and people looking for skills:

```
/legal-builder-hub:related-skills-surfacer
```

The other is to open the README of the plugin you installed and read the part titled "What this plugin does not do." That will tell you whether the task is outside what the plugin covers.